A user preparing a demand letter need not have every citation ready: placeholders for statutes or rules are fine, as the draft will flag `[CITE:___]` regardless. Dates of the triggering event do matter, because limitation statutes and notice periods depend on them, and sharing the contract, correspondence or evidence is said to make the draft "materially sharper." These points, along with questions on contract provisions and governing law, come from the demand-intake skill of Anthropic's claude-for-legal litigation-legal plugin.